**How to cite whole help center articles with the Claude API in Python**

These steps make Claude treat each article as one citable chunk instead of citing individual sentences. They follow the Claude Cookbook citations example, published March 14, 2024, and use the Anthropic Python SDK with `claude-sonnet-5-5`.

1. Wrap each article in a custom content document. This is a document block whose `source` has the type `"content"`, and it lets you decide the chunks yourself.
2. Put the entire article body into a single text block in the `content` list.
3. Add a `title` and set `"citations": {"enabled": True}`.
4. Send the list of document blocks as the content of one user message, then send the question as a text block in a second user message. Describe the support-bot role in the system prompt.

```python
import anthropic

client = anthropic.Anthropic(api_key=ANTHROPIC_API_KEY)

documents = []
for title, body in articles:  # your (title, body) pairs
    documents.append(
        {
            "type": "document",
            "source": {"type": "content", "content": [{"type": "text", "text": body}]},
            "title": title,
            "citations": {"enabled": True},
        }
    )

response = client.messages.create(
    model="claude-sonnet-5-5",
    max_tokens=2048,
    system="You are a customer support bot working for PetWorld.",
    messages=[
        {"role": "user", "content": documents},
        {
            "role": "user",
            "content": [{"type": "text", "text": f"Here is the user's question: {QUESTION}"}],
        },
    ],
)
```

To check the result, look at the `citations` array on the response's text blocks. Citations from these documents have the type `content_block_location`. In the Cookbook's output for a question about a missing tracking number, `document_title` was "Order Tracking Information" and `cited_text` held the full article, not one sentence from it.